**Shadow mode — not blocking** is a badge on the Inference hooks settings page of a Claude Enterprise organization. It is shown while shadow mode is active, the state in which the organization's AI security server receives live traffic and returns verdicts but its denies don't block requests. The badge doesn't rule out every refusal: with **Check files** (beta) on, a few files are still refused in shadow mode, for example if Anthropic can't read the organization's settings.